# How to update an item and read the status report in the closing-checklist skill

The closing-checklist skill in Anthropic's claude-for-legal corporate-legal plugin keeps a deal's closing checklist in a YAML file. Two of its modes handle day-to-day work: Mode 3 records a change, and Mode 4 reports what is blocking the close.

**Step 1: Send the update.** Run the command and follow it with the item's ID and its new status:

```
/corporate-legal:closing-checklist
CP-002: Acme responded, consent form attached, needs countersignature
```

This triggers Mode 3, in which Claude is instructed to find the item and revise its status and the last-updated date. The dataroom-watcher agent can supply an update in place of a person.

**Step 2: Pull the report.** Running the command with no status update produces the Mode 4 report, titled "Closing Checklist Status". It gives the target close date, the number of days out, and counts of total, done, in-progress and not-started items.

**Step 3: Read the four groups.** Items fall under 🔴 Blocking and at risk, 🟡 Blocking, on track, ✅ Complete, and Not blocking (post-closing, informational). The two blocking groups are tables with the columns ID, Item, Due, Status and Days to due. A final "Critical path" line names the item or items that would push the close date if they slipped.

**Step 4: Check who receives it.** The report begins with a work-product header, which differs by the user's role, and a notice. Because the report derives from the purchase agreement, diligence findings and internal deal records, it inherits their privilege and confidentiality status. Sending it beyond the privilege circle, to the counterparty or broader business teams, can waive privilege, so the notice asks you to confirm the distribution list before sending.